**I figured I'd register the Managed Agents webhook today and copy the secret out of the Console next week, when we deploy. Any problem?**

Yes: the signing secret is shown once, at creation, so copy and store it the moment you register the endpoint. It won't be displayed for you next week.

You can recognize it by the `whsec_` prefix, and it is 32 bytes. Every Managed Agents webhook delivery is HMAC-signed, and this secret is what your handler verifies against. At deploy time, put it in the `ANTHROPIC_WEBHOOK_SIGNING_KEY` environment variable, where the SDK's `client.beta.webhooks.unwrap()` reads it. The Console's Manage -> Webhooks page also supports secret rotation.